**I set a custom `completionExecutor` on my Anthropic Java client, yet logs show some callbacks on other threads. I thought it ran all of them. Bug?**

That's expected. The completion executor in the Anthropic Java SDK starts async requests, processes responses and runs callbacks already chained onto a future when the call completes. Three kinds of callback bypass it:

- A callback added after the future has completed runs on the thread that adds it.
- Methods with an `Async` suffix, such as `thenApplyAsync`, don't use the completion executor.
- Handlers for async streams, which process response chunks as they arrive, run on the `streamHandlerExecutor`.

Compare the callbacks in your logs against these cases, starting with whether the future was already complete when you attached them.